**Q: Matplotlib calls for the football field in Anthropic's initiating-coverage skill?**

The skill's sample code for Task 4, in Anthropic's financial-services repository, makes each range bar float by giving `ax.barh` a width of `high - low` and a starting point of `left=low`. The current and target price lines come from `ax.axvline`. The x-axis reads "Price Per Share ($)", and the file is saved at 300 DPI on a white background. These are the relevant lines, where `i`, `method`, `low`, `high` and `color` come from a loop over the valuation methods:

```python
ax.barh(i, high - low, left=low, height=0.6,
        color=color, alpha=0.7, label=method)

ax.axvline(x=current_price, color='red', linestyle='--', linewidth=2,
           label=f'Current: ${current_price}', alpha=0.7)
ax.axvline(x=target_price, color='black', linestyle='-', linewidth=2,
           label=f'Target: ${target_price}')

ax.set_xlabel('Price Per Share ($)', fontsize=12, fontweight='bold')

plt.savefig('chart_32_valuation_football_field.png',
            dpi=300, bbox_inches='tight', facecolor='white')
```